**Q: A colleague told me the narrative in a Clinical Trial Forecast report starts with a waterfall of the treatment effect and is organised around it. Is that right?**

Yes. The report style guide of the clinical-trial-forecast skill, in Anthropic's anthropics/life-sciences repository, has the effect waterfall open the narrative, and the narrative's stages then follow its bars. The waterfall steps from the earlier phase 2 result to the effect observed in phase 3, in this order:

1. Phase 2 delta
2. Selection correction
3. Haircuts
4. Retention
5. True phase 3 effect
6. Observed

The guide also calls the second step the winner's-curse correction, and describes the fourth as phase 2 to phase 3 retention or attenuation, calibrated on precedent pairs.